**Decision guide: should a Linux Zoom Video SDK project use chat?**

The partner-built Zoom plugin for Claude, published in the anthropics/knowledge-work-plugins repository, contains a Video SDK skill with a Linux example about chat. The questions below apply that example's recommendation to a project.

*Does the project include a bot that takes commands?* If it does, chat is a recommended fit, because bot commands appear on the example's list of reasons to use it.

*Does the project need to report on its own state?* Status updates are also on the list, so chat suits this need as well.

*Does a media pipeline need a way to be controlled?* The example lists "control channel for media pipelines" as its remaining use, which means that chat can be the path over which control messages travel.

*What role would chat play overall?* The pattern is intended for projects in which chat is a lightweight channel, used for control or for status, that surrounds a media workflow. A project in which chat fills that supporting role matches the stated condition.

Developers who have not yet settled on a Zoom product can turn to the plugin's slash workflows, which are implemented as skills under `skills/`. The `/start` workflow takes a Zoom app idea and routes it to the right product and build path. The `/build-zoom-bot` workflow covers building bots, recorders, and real-time meeting processors.